**Troubleshooting: linking stalls before a connection exists (Claude Platform OAuth linked billing, beta)**

Linked billing lets your app bill Claude API usage to a customer's own Claude organization. Linking creates a connection, the record that ties that organization to one of your user profiles. In both failures below, no connection is made.

**Symptom: the person is back in your product, but no callback arrived.**

Three situations produce this result, and your app can't distinguish them:

- The person closed the approval page.
- The `request_uri` expired. It lasts 10 minutes from creation.
- The `request_uri` had been used before. Each one works a single time.

For an expired or reused `request_uri`, the approval page shows an error and doesn't return the browser to your app. The remedy is the same for all three: create a new pushed authorization request and send the person to approve again.

**Symptom: the code exchange returns `unauthorized_client`.**

Open the app in the Claude Console and check three things:

1. The app has an operator service account. If it doesn't, `error_description` reads `the client is not registered for this grant`.
2. The app has a default workspace that isn't archived.
3. The operator service account belongs to that workspace. Choose one that it's a member of, such as the built-in workspace named **Default**.

When check 2 or 3 fails, `error_description` names the workspace problem.

Keep the authorization code. This refusal doesn't consume it, and it's valid for 5 minutes, so fix the setup and exchange the same code again. A saved change can need a few minutes to reach `auth.claude.com`, so wait and retry after a second refusal. If the code expires during the wait, the customer has to approve again.